# Worked example: replacing an archived tag key on a full Claude project

An organization retires its `dept` tag key in favor of an existing `cost_center` key. An owner has archived `dept`, and a developer now updates one project through the Claude Admin API's project tag endpoints (beta, header `ce-project-tags-2026-10-09`). A tag is a key and value pair on a project.

**Step 1: read the current tags** with Get Project Tags.

```
GET https://api.anthropic.com/v1/organizations/apps/projects/{claude_project_id}/tags
```

The response has 16 tags, and `dept` is one of them. Archiving leaves projects untouched, so the tag stays and the API keeps returning it.

**Step 2: count.** A project may hold 16 tags after a request, and tags of archived keys are part of that count. Adding `cost_center` alone would make 17.

**Step 3: swap in one call** with Update Project Tags.

```
POST https://api.anthropic.com/v1/organizations/apps/projects/{claude_project_id}/tags
```

The request removes `dept` and sets `cost_center`, which leaves 16 tags. It names two tag keys, well under the 64 allowed per request, removals included. The other limits are organization-side: 64 active tag keys, and 250,000 active values on each key's list.

Removal is allowed for an archived key. Giving the project a different `dept` value is not, and neither is adding to the `dept` list. Resending the `dept` value that the project already had would have succeeded with no effect. The chosen `cost_center` value must not be archived, because the project doesn't have it yet.

**Step 4: wait for reports.** The change may need some hours to arrive. In the meantime, reports can place later usage under the previous value or under no value, and they usually correct this within 1 or 2 days.